Claude Opus 5.5's step from `high` to `xhigh` effort added about 1.4 points on Anthropic's SWE-bench Pro coding subset and multiplied the cost by 2.5. Effort is a per-request Claude Platform setting that exchanges cost for intelligence. The evidence behind the two settings is uneven: `xhigh` was run once, whereas the figures for `low`, `medium` and `high` are each an average of two runs. Anthropic made all of these runs on September 19 to 20, 2026.